**Q: I assumed my Claude Code mod's `Placed` render hook only fires for rows my own mod added. Is checking the row's id enough?**

It isn't. A `ui.render` hook for `{ component: 'Placed' }` runs for every mod's rows, which are the lines that mods add to the terminal transcript with `$.ui.place` (Claude Code v2.1.314 or later). Another mod can also use the same `id` as yours. Compare both the plugin name and the id, and hand anything else on with `next(e)`:

```javascript
on('ui.render', { component: 'Placed' }, async ($, e, next) => {
  if (e.props.plugin !== $.plugin.name || e.props.id !== 'build-status') return next(e)
  const { Text } = $.ui.resolve(e)
  return Text({ children: ['Build: passing'] })
})
```

With both checks in place, `Build: passing` is drawn only for the `build-status` row that belongs to your mod.